**A helper that can't delegate further or leave planning**

Sofia chains several helpers in Claude Code to audit a monorepo. The deepest one can't start another helper, and a different one has no way to exit plan mode. She wonders whether running them in the foreground would fix either problem.

It wouldn't. Two tools are removed from subagents conditionally, and the conditions are the same in the foreground and the background.

`Agent`, the tool that spawns subagents, is removed when the subagent is at the depth limit, the limit on how deeply subagents can nest. In a fork at that limit, the tool stays listed but returns an error instead of spawning.

`ExitPlanMode` is removed unless the subagent's `permissionMode` is `plan`. Listing either tool in the `tools` field doesn't override these conditions. Sofia moves the delegation to a subagent higher in the chain and sets `permissionMode` to `plan` where `ExitPlanMode` is needed.